**Who chooses the tools for a query**

Claude can only pick from tools that it has been told about, so a client has to supply tool descriptions alongside the user's question. Those descriptions originate on the Model Context Protocol (MCP) server, which the client asks for its available tools when a query comes in. Claude then decides which tools, if any, the query needs. The Ruby client in the "Build an MCP client" tutorial, `client.rb`, opens its handling of every query this way.